**Q: My MCP App is mostly for people using Claude on web and desktop, so I can ignore safe areas, right? Those are a phone thing.**

That's a mistaken assumption, because safe areas aren't specific to mobile. On web and desktop, Claude's composer, the box where users type messages, can overlay the bottom of an inline MCP App. A button pressed up against the bottom edge can end up underneath it.

Avoid placing interactive controls flush against any edge of the app. Read the pixel values in `hostContext.safeAreaInsets.{top, right, bottom, left}` and apply them as padding on your root container, or as `scroll-padding` on scroll-snap containers.